Where does the Admin API key go when a script or a terminal session calls Claude's Rate Limits API? It goes in the environment. The Anthropic SDK's default client looks for the key there, and the CLI looks in the same place, so one variable covers both tools. Its name is `ANTHROPIC_API_KEY`, and for these Admin API endpoints a key scoped to a single workspace won't work as its value.